Fifty-eight connections per server on Kubernetes, or 29 per server on Docker Compose, is what the database and any pool must allow before self-hosted Claude Managed Agents servers stop using PgBouncer in transaction mode. That move is preparation for the 0.20.0 upgrade and can make requests fail, so low-traffic hours suit it best. With the capacity in place, either connect the servers straight to the database or keep PgBouncer and put it in session mode. Confirm the result by starting a session once restarts have completed.